Which Claude model should a cost-reduction effort start from? A baseline eval helps answer that, because use cases differ in the intelligence ceiling they need. The Claude Cookbook notebook "Cost Optimization on the Claude API" uses Opus, `claude-opus-5`, as its default workhorse, but that choice may not suit every product. Making the task work on a capable model, writing the eval and recording the baseline together form the preparation step, which comes ahead of every Claude API cost lever.